**The Vaults API (Claude API, beta)**

The Vaults API is documented in the beta section of the Claude API reference on platform.claude.com. It covers two kinds of resource. Vaults are managed through endpoints under one base path, and the credentials held inside a vault are managed through endpoints nested beneath that vault's path:

```
/v1/vaults
/v1/vaults/{vault_id}/credentials
```

In the second path, `{vault_id}` is a placeholder for the identifier of the vault that contains the credentials.